Linked billing and signing in with Claude (beta) are separate Claude Platform features that do different jobs. Linked billing lets a product's customers pay for the Claude usage in that product. Signing in with Claude lets people log in with a Claude account. When a user approves a sign-in, the app gains no ability to bill that user, and it gains no ability to use Claude on that user's behalf.